Lena types "yes qwert" on her phone to let Claude Code edit a stylesheet, and autocorrect turns it into "Yes Qwert". Her bridge ignores the approval, so she has been retyping replies letter by letter.

The bridge is a Claude Code channel, an MCP server that uses permission relay to carry tool approval prompts to chat and verdicts back. Two small details in its TypeScript inbound handler absorb the capitals. The `/i` flag makes the regex tolerate autocorrect, and the captured request ID is lowercased before it returns to Claude Code, whose IDs are five lowercase letters:

```ts
const PERMISSION_REPLY_RE = /^\s*(y|yes|n|no)\s+([a-km-z]{5})\s*$/i

const m = PERMISSION_REPLY_RE.exec(message.text)
if (m) {
  const id = m[2].toLowerCase()  // send this as request_id
}
```

The handler should check the sender before any of this. Channels remain a research preview, which Team and Enterprise organizations must explicitly enable.